**`.github/workflows/claude.yaml`: responding to `@claude`**

A workflow at `.github/workflows/claude.yaml` makes the Claude Code GitHub Action listen for `@claude` in PR comments and issue comments. When mentioned, Claude pushes commits and posts comments describing what it did. The `id-token: write` permission lets the action sign in as the Claude GitHub app.

```yaml
name: Claude Code
on:
  issue_comment:
    types: [created]
  pull_request_review_comment:
    types: [created]
jobs:
  claude:
    if: contains(github.event.comment.body, '@claude')
    runs-on: ubuntu-latest
    permissions:
      contents: write
      pull-requests: write
      issues: write
      id-token: write
      actions: read
    steps:
      - uses: actions/checkout@v6
        with:
          fetch-depth: 1
      - uses: anthropics/claude-code-action@v1
        with:
          anthropic_api_key: ${{ secrets.ANTHROPIC_API_KEY }}
          claude_args: "--max-turns 5 --model claude-sonnet-5"
```